The same tight token limit can cost one model far more than another. With each turn held to 16,384 tokens on Anthropic's internal repository tasks, Claude Opus 5.5 at `medium` effort still solved more than half, averaging 57.6% across runs of 58.2% and 57.0%. Claude Fable 5.2 at `high` solved about a fifth, with runs of 19.5% and 21.1%. The grading code differed in version between the two models, which limits a direct comparison. The limit under test is the output cap.